A lead list built by web research takes longer and comes out smaller than one pulled from Apollo, yet its rows are often of higher quality, since every company on it was actually examined. For that reason Claude is told not to regard such a list as degraded output. This guidance comes from the sourcing guide of lead-finder, the look-alike company skill in the Small Business plugin by Anthropic.